**Does Anthropic's intro webinar cover making Claude Code aware of my project, in a way that lasts?**

Yes. "Claude Code in an Hour: A Developer's Intro" shows how to build a persistent, project-aware setup for Claude Code, the tool that lets developers delegate coding work from the terminal. The webinar names three things that help with this: CLAUDE.md, smart prompting and structured workflows. It presents them as a way to build that setup from day one. The session is on demand and is meant for developers who have some coding experience and are comfortable in a terminal but are new to Claude Code.